**We need to restore our self-hosted Claude Managed Agents database from a backup. We paused a rogue agent after that backup was taken. Does the pause survive?**

It doesn't. A database restore drops any pause request that is newer than the backup. The same applies to a forced stop made after the backup. With those records gone, the affected agents can work again.

Before restoring, compare the backup's time with when you paused agents or forced any stops. Anything more recent than the backup will be missing afterward, so plan how to keep your rogue agent paused through the restore instead of assuming the pause carries over.